Before trusting her agent's condensed history, Mei wants to log each moment it gets condensed and read what survived.

Her agent uses SDK-based context compaction, meaning `compaction_control` on `client.beta.messages.tool_runner` in the Anthropic Python SDK (0.74.1 or later). Compaction clears the history and keeps only a summary, so a drop in the message count between turns shows that it happened. A Claude Cookbook tutorial from November 24, 2025 checks for it like this, where `runner` is the tool runner object:

```python
prev_msg_count = 0
for message in runner:
    messages_list = list(runner._params["messages"])
    curr_msg_count = len(messages_list)
    if curr_msg_count < prev_msg_count:
        print(messages_list[-1]["content"][-1].text)
    prev_msg_count = curr_msg_count
```

The printed line is the summary text, taken from the last content block of the last message. This check belongs to the SDK approach, which suits older models or a cheaper summarizer. Server-side compaction is recommended for Opus 4.6.